**Q: My Managed Agents session runs two threads side by side. If both are busy for the same minute, that counts as two minutes of runtime, right?**

No, it counts as one. In the beta Claude Managed Agents API, a session usage snapshot (`BetaManagedAgentsSessionUsageSnapshot`) has an optional `active_seconds` field. It holds the cumulative time in seconds during which the session had at least one thread in running status, and overlapping activity from concurrent threads is counted once. Two threads running through the same 60 seconds add 60 to `active_seconds`, not 120.

This matters for cost, since `active_seconds` is the duration on which the session's runtime cost is priced.